`f.ID`, the file ID, is the name under which Go code should save a file downloaded from a Claude Managed Agents session (beta). The alternative, `f.Filename`, holds a name that the agent or the uploader chose, so it stays out of the output path. With the Anthropic Go SDK, where `f` is a listed file and `data` its downloaded bytes, a per-session directory is created first and the file is written into it:

```go
outDir := filepath.Join("session_files", session.ID)
if err := os.MkdirAll(outDir, 0o755); err != nil {
    panic(err)
}
if err := os.WriteFile(filepath.Join(outDir, f.ID), data, 0o644); err != nil {
    panic(err)
}
```